**Design note: planning Claude workspaces around CMEK keys**

*Context.* Our team will attach keys held in AWS KMS to workspaces on Claude Platform, using customer-managed encryption keys (CMEK). Four platform behaviors shape the rollout.

*Decision 1: settle the key for each workspace before attaching it.* Swapping keys on a workspace isn't possible. A second key is rejected with "This workspace already has a different external key attached." Any later move to another key therefore means a new workspace, so each attachment gets a review before it happens.

*Decision 2: change retention ahead of attachment.* Our organization is on legacy zero data retention (Legacy ZDR). A CMEK key requires a workspace that retains data, and without that the attachment fails with "CMEK keys can only be attached to workspaces in this organization that have inference data retention enabled." Each target workspace is switched to **Standard data retention** as the step before attachment.

*Decision 3: confirm access early.* The person doing the work checks that the **Encryption keys** section appears in the Claude Console after choosing **Organization** on the Data retention page. If it doesn't, there are two explanations: their role doesn't include the section, or CMEK isn't turned on for our organization. Turning CMEK on is done by our Anthropic account team, so in that case we contact them.

*Decision 4: warn whoever reads CloudTrail.* On Claude Platform and Claude Enterprise, Anthropic checks a key each time it is verified, attached to a workspace, or viewed on claude.ai. Every check writes four access-denied errors to AWS CloudTrail, and these are expected. Verifying a key once and attaching it to one workspace makes two checks, which means eight such entries.